`unknown_error` is the broadest `result.error.type` for a failed dynamic workflow run in Claude Managed Agents (beta). It covers three situations: the server couldn't continue the run, the session terminated on an unrecoverable error, or the run exceeded one of the server's further limits on a workflow. Two limits are excluded because they have dedicated values. A run whose lifetime passed reports `timeout_error`, and a run that went over its thread limit reports `thread_limit_error`.